**Four Ways to Put Folder Content in Front of Other People**

Four of the skills in the Folder plugin for Claude, found in the Claude Marketplace, concern making content available to others. A skill here is a named component of the plugin that covers one kind of task. The four differ in what goes out and in what form.

| Skill | What goes out | In what form |
|---|---|---|
| folder-artifacts | A page that Claude wrote | An artifact published to Folder |
| folder-sharing | A file or a folder | A link |
| folder-websites | A folder | A website |
| folder-selling | Files and folders | A product, sold or given away |

With folder-artifacts, the published page can be shared, the notes that people leave on it can be read, and the page can be changed with a new version.

Link settings are the subject of folder-sharing. The listing names them as "anyone with the link, a password, anyone, an end date". The same skill covers stopping a link and explains where company sharing and invites are set.

For folder-websites, the choice is the address. A site can go online at a free name on folder.dev or at a domain the person owns, and the skill also covers taking the site down.

Stripe is mentioned only in the description of folder-selling. Besides connecting Stripe, that skill covers what can be sold, prices, free downloads and emails, previews, changes, and how a product did. Giving something away falls under it just as a sale does.